**Q: My Claude Managed Agents coordinator lists its child agents by ID only, so it always runs their newest versions, right?**

It doesn't. A coordinator is an agent created with a `multiagent` roster, such as `multiagent={"type": "coordinator", "agents": [standards_researcher.id, lesson_writer.id]}` in the Python SDK. Although that list holds plain IDs, the roster pins each child agent to the version that is current when the coordinator is created. The pin matters once you update a child later, because the roster still refers to the earlier version. To know what was pinned, note each child's `version` from its create response before you create the coordinator. Managed Agents is a beta feature behind the `managed-agents-2026-04-01` header.